**Q: Our enterprise has three linked Claude organizations. I assumed one admin key with `write:plugins` could manage plugins in all of them. Can I use the key from org A to run a pilot rollout for a plugin in org B?**

No. In the Claude Enterprise Plugins API, `write:plugins` acts only on the organization where its key was created, so a key from org A can't change installation settings for a plugin held in org B.

A pilot-group rollout needs `read:rbac_groups` to look up the group and `write:plugins` to set its installation settings. You have two ways to arrange that. Create one key in org B, the organization holding the plugin, and grant it both scopes. Or keep your existing key for the group lookup and create a second key in org B for the `write:plugins` steps.